A tool's output has to travel back to Claude labeled with the call that asked for it. Consider a `list_calendar_events` tool that returns an existing meeting from 14:00 to 15:00. The Claude API request for that lookup came in a `tool_use` block with a unique `id`, so the application copies the `id` into its reply. That reply is a `tool_result` block, and the field that receives the copied value is `tool_use_id`. In Python, where `block` is the requesting `tool_use` block:

```python
events = {"events": [{"title": "Existing meeting", "start": "14:00", "end": "15:00"}]}
reply = {"type": "tool_result", "tool_use_id": block.id, "content": json.dumps(events)}
```